**Lecture notes: three platforms, one availability entry for on-demand compaction**

1. *The feature.* On-demand compaction lets an application pick the moment when Claude summarizes a conversation. The summary comes back as a signed `compaction` block that replaces the summarized messages in later requests.

2. *Its status.* The feature is in beta. Until an experimental feature or new model capability joins the standard API, a beta header is how a developer reaches it. Here the header value is `compact-2026-09-04`.

3. *The grouping.* Three offerings have identical terms: Claude Models on Google Cloud (Anthropic managed), Claude Models on Google Cloud (Google managed), and Microsoft Foundry (hosted on Anthropic). On each, the API is the Messages API, the status is Beta, and the models are the same. Learn the list once and it covers all three.

4. *The count.* That list holds 17 models: six Opus, four Sonnet, three Fable, three Mythos and a single Haiku, Claude Haiku 5.5.

5. *Fable.* The three versions are Claude Fable 5.2, Claude Fable 5.1 and Claude Fable 5. Who manages the Google Cloud offering makes no difference to them.

6. *Mythos.* The three versions are Claude Mythos 5.2, Claude Mythos 5.1 and Claude Mythos 5. Claude Mythos Preview is a separate model and is absent from this list.

7. *The exception.* Microsoft Foundry (hosted on Azure) is outside the group and has its own entry. None of the three Fable versions appears in it, and it names no Mythos model at all.